The technical founder of a small company has several improvements she wants to try and little patience for working through them one after another. Anthropic reported on May 11, 2026, that early users of agent view, the Claude Code screen for managing all sessions in one place, were using it to scale the number of concurrent sessions. In the pattern Anthropic described, a developer dispatches several ideas at once and later returns to a list of pull requests ready for review. Each idea can be paired with a skill, though that pairing is optional. To follow the pattern, the founder can launch each idea as a fresh background session with `claude --bg [task]`, then open the list with `claude agents` when she is ready to review.